**Working directory and `PATH` of the status line program**

The status line program, which Claude Desktop on third-party (3P) runs to get the organization text above the message box, starts with `/` as its working directory, or `System32` on Windows. Its `PATH` is `/usr/bin:/bin:/usr/sbin:/sbin`, while on Windows it consists of the System32, Windows, and Windows PowerShell folders. The program should therefore call other tools by their full path.